A backend engineer at a logistics firm worries that anyone who learns his Zoom event URL could post fake events to it. The Zoom plugin's webhook example (anthropics/knowledge-work-plugins) checks a signature on each event request before processing it.

It reads the `x-zm-signature` and `x-zm-request-timestamp` headers, rebuilds the signed message, hashes it with HMAC-SHA256 keyed by the webhook secret, and compares `v0=` plus the hex hash with the header:

```javascript
function verifyWebhookSignature(req) {
  const signature = req.headers['x-zm-signature'];
  const timestamp = req.headers['x-zm-request-timestamp'];
  const payload = `v0:${timestamp}:${JSON.stringify(req.body)}`;

  const expectedSignature = `v0=${crypto
    .createHmac('sha256', process.env.ZOOM_WEBHOOK_SECRET)
    .update(payload)
    .digest('hex')}`;

  return signature === expectedSignature;
}
```

When the values differ, the handler logs an error and answers HTTP 401 with the text "Invalid signature".